# True or false: checking your knowledge of stuck sandboxes

These statements concern self-hosted Claude Managed Agents, where an administrator sometimes stops a sandbox by hand. A `Terminating` pod is a Kubernetes sandbox pod that has been deleted but whose code can still run.

**1. Once `kubectl` prints `deleted`, the sandbox pod has stopped.**
False. The message comes first, and the old pod can run until the command returns.

**2. `--force` makes a stuck pod stop faster.**
False. It only hides the pod. Deleting again doesn't always end the pod sooner either.

**3. The `Terminating`-pod procedure includes the work item and credentials.**
True. Its seven steps are listing the pods, finding each pod's session, ending the processes, checking the pod, force-stopping the work item (the session's entry in the environment's queue), deciding whether to power off the node, and revoking and replacing credentials. After step 7, skip steps 2 and 3 of the regular sandbox stop, which cover the work item and credentials.

**4. Powering off a node affects only the suspect pod.**
False. The node's other pods end as well, and their commands can run again. Every session on the node waits until it's repaired or deleted. It's the option for when you can't wait.

**5. When you power off a node, you delete it first.**
False. Power off the machine, and delete the node only after that.

**6. An event stream opened with a single sign-on token closes the instant the token expires.**
False. It ends a minute after expiry. Streams that a leaked key or worker token opened are different, and can stay open until you restart the servers.